**Where earlier Claude Desktop work goes after a move to the admin console**

Work that users did before a Claude Desktop fleet moved to the Enterprise Admin Console remains on their devices. For it to show up under the new organization, the app has to make a copy on the same device, which it does when automatic import is on. The copy is triggered a single time on each device: the user signs in to the organization, and the next start of the app performs it. Administrators should therefore have the configuration complete before the first sign-ins.